**Reading a citation range such as 0 to 1**

A range of 0 to 1 on a search result citation covers one text block, not two. Claude Messages API citations of type `search_result_location` describe a slice of the `content` array in the `search_result` block you sent. Counting begins at zero, and the upper bound points just past the last cited block, so it always exceeds the lower bound. A single-block result thus yields 0 and 1, and the second block of a three-block result yields 1 and 2. The lower bound is `start_block_index`; the exclusive upper bound is `end_block_index`.